# Briefing: code-modernization plugin, release 1.0.0

**What it is.** The code-modernization plugin for Claude Code helps understand, plan, modernize and check a legacy codebase. It is published in `anthropics/claude-plugins-official`, and this briefing draws on its changelog.

**How updates arrive.** The version number is kept in `.claude-plugin/plugin.json` and is changed with every release. Claude Code offers an update only when the number changes.

**Entry point.** Release 1.0.0 added `/code-modernization:modernize`, which the changelog calls a front door. The user is asked once what they want done, the answer goes into `analysis/<system>/INTENT.md`, and the command shows the road and gives the exact first command. With `--source <path>` the code is linked, so no copying is needed.

**Early access feature.** The release included a live progress pane for the terminal, marked early access. It shows the estate map, the rule review deck, the sign-off dialog and the proof at a glance.

**Usage counts.** The plugin collects counts in whole numbers only, and a switch turns them off. They cover four areas:

- which commands run;
- how far a system gets;
- what the plugin runs on: operating system, python status and path problems on Windows;
- which kinds of failure happen: python missing, blocked by a permission rule, model errors and the plugin's own script errors.

At session start the plugin also says what it runs on, once per version and machine. The Telemetry section of the plugin's README is where the changelog points for details.